A six-section memo instruction asks an agent to close with headed parts for problem summary, evidence, duplicate check, recommended label, next steps and confidence. Anthropic sent this format to Claude Sonnet 5 on August 19, 2026, along with the words "Be thorough and explicit.", on a 20-issue triage job. Averaged over three runs, it generated six times the output tokens of the baseline format, which asked for just two lines: a LABEL line and a SUMMARY line of one or two sentences.